**Where do I actually add the remote Microsoft 365 connector for Claude Desktop on 3P, and does saving it push it out to users?**

That depends on which of two places you use.

In the Enterprise Admin Console, go to **Organization settings > Desktop 3P > Connectors** and select **Add** under **Managed MCP servers**. Pick **Microsoft 365** under **Remote templates**, fill in Client ID, Tenant ID, and Scope, and select **Save changes**. That deploys the configuration.

In Claude Desktop's in-app configuration window, open **Connectors**, select **Add server**, use the same template, and select **Save Changes**. You then have to deploy the configuration through your device-management tool.

Either way, revoke the connector's write scopes before deployment if you want it read-only or want writes limited to specific users.